**How can I tell who can see an Artifact, and why is my stored value stale?**

*I track Artifact visibility with an incremental job filtered on update time. Someone shared a folder yesterday and my table still shows the old setting.*

Visibility is the `read_mode` field returned by `GET /v1/compliance/apps/code/artifacts` in the Claude Compliance API. Its values are `owner` (only the owner), `users` (a named set of users), `org` (every member of the Artifact's organization) and `public` (anyone on the internet).

Your job missed the change because folder operations, such as sharing or unsharing a folder or moving an Artifact or folder, can alter `read_mode` without touching `updated_at`. Time filters therefore don't pick those changes up. List without the time filter to see each Artifact's current `read_mode`.